The key metrics analysis of the equity-research earnings command in Anthropic's anthropics/financial-services repository has four parts. It breaks revenue down by segment and geography, traces margin trends at the gross, operating and net levels, records whether the company's guidance was raised, maintained or lowered, and provides updated forward estimates for the earnings update report.